# Questions and answers: gateway, cloud and Slack changes in the Claude Code 2.1.282 changelog

The Claude Code changelog covers more than the terminal tool. Its 2.1.282 entry also lists changes to the Claude apps gateway, to cloud sessions and to Claude Tag, the label used for Claude's Slack features.

**Can the Claude apps gateway remain ready while its database briefly goes away?**
Yes. Version 2.1.282 added `store.readiness_grace_seconds` so that `/readyz` can stay ready during a short Postgres outage such as a database failover.

**Can a running cloud session hold repositories from two GitHub owners?**
It can. The 2.1.282 entry added attaching a repository from a different owner, a fork's upstream for instance, to a running session that already has one. This includes sessions that were started from Slack.

**What did cloud sessions gain for Git servers other than GitHub?**
Their repository menu gained an "Open repository" link and an "Open compare page" link. The links were added for sessions whose repository is hosted somewhere other than GitHub.

**Which model does a newly connected Slack workspace use with Claude Tag?**
It follows the current default model. Before the change, a workspace kept whichever model had been the default when it was connected. The entry describes this for newly connected workspaces.

**Why do Claude's Slack cards look wider?**
Claude presents plans, tables and details in bordered cards in its Slack replies. The 2.1.282 entry changed those cards from a narrow width to wide by default.